**Welcome letter to a new prompt writer: Claude's Developer Console tools from 2024**

Hello, and welcome to the team. You asked where the prompt tools in the Claude Platform's Developer Console came from and what each was for. They arrived in two installments during 2024.

The first installment, on May 10, 2024, was the prompt generator. It tackled the blank page. With it, a developer guided Claude to produce a high-quality prompt tailored to a specific task. Suppose the job was sorting customer emails into billing, shipping and returns. The generator was the tool for getting a prompt written for that job.

The second installment, on July 9, 2024, brought two features at once. One was automatic test case generation: Claude could produce test cases for a prompt inside the Developer Console, which spared the developer from composing every case by hand. The other was the output comparison mode, which placed the outputs of different prompts side by side. With a short and a long version of the email-sorting prompt, a developer could read what each produced next to the other and pick between them.

It helps to attach one noun to each feature. The prompt generator yielded prompts. Test case generation yielded test cases. The output comparison mode displayed outputs. Claude did the generating in the first two, and the third was a way of viewing results.

Keep the order in mind when you read our older project notes. Anything dated between May 10 and July 8, 2024 could have used the prompt generator, but the two features that help to evaluate a prompt had not yet been released.